**`add_assistant_message` and `add_user_message` inside a tool loop**

In a Python tool-use loop for the Claude API, `add_assistant_message` and `add_user_message` are helpers that keep the message history current. `add_assistant_message` stores each Claude response right after it arrives, before the code checks whether a tool was requested. `add_user_message` stores the tool result blocks, which hold the output of the tools that ran, so they are in the history before the next call.

```python
response = chat(messages)
add_assistant_message(messages, response)

# Pseudo code
if response isn't asking for a tool:
    break

tool_result_blocks = run_tools(response)
add_user_message(messages, tool_result_blocks)
```